Verifying a sign-up, confirming an order, chasing an invoice, answering an inbox and placing a call have something in common: in each one, an AI agent has to get through to a person. The argument that every agent sooner or later faces such a moment is the rationale given in the Claude marketplace listing for Bird, a plugin that lets Claude send email, SMS and WhatsApp messages and make calls.